Writing a quarterly earnings update well involves choosing a headline, avoiding known mistakes and checking the finished report before delivery. Anthropic collected guidance on these points in a single reference file: sample headlines, practical tips, common errors, and checklists for content, format and citations. The file is best-practices.md, stored in the references folder of the earnings-analysis skill. That skill ships with the earnings-reviewer agent plugin in the anthropics/financial-services repository on GitHub.